**I figured every cloud that hosts Claude offers parallel tool calls through Managed Agents too. We run on Amazon Bedrock (bedrock-runtime). True?**

That assumption doesn't hold. For Amazon Bedrock (bedrock-runtime), the availability table for parallel tool use lists only the Messages API. The same goes for Amazon Bedrock, Claude Models on Google Cloud (Google managed), and Microsoft Foundry: none of the four has a Managed Agents entry. On all of them, the Messages API offers the feature, several tool calls in one response, as Available for all models and on by default.

Managed Agents appears in the table for three other platforms: the Claude API, Claude Platform on AWS, and Claude Models on Google Cloud (Anthropic managed). There it is in beta for all models, with parallel tool use always on.